What starts each piece? A developer at a landscaping company sorts four requests for Claude by that question, and each maps to a different component of a Claude Enterprise plugin, a package that extends Claude for the organization's members.

The planting guide should come into play whenever a job involves it. That is a skill: instructions and files that Claude loads when a task calls for it.

Estimators want to start the weekly quote summary themselves. That is a command: a saved prompt that a member runs by typing `/` followed by the command's name.

Irrigation sizing deserves a specialist. That is an agent: a helper assistant with its own instructions, to which Claude can hand part of a task.

One check must happen without anyone asking. That is a hook: an action that runs automatically when an event occurs in a session, such as before Claude uses a tool.